**`view` in List Memories**

`view` is an optional query parameter, of type `BetaManagedAgentsMemoryView`, on the beta Claude API endpoint List Memories. It decides whether each memory in the response carries its text in the `content` field. The default value, `basic`, sets `content` to `null`. The value `full` includes the content, and a page then holds at most 20 items.

```
GET /v1/memory_stores/{memory_store_id}/memories?view=full
```